**Q: The way I understand it, if the agent is merely waiting on an async tool, it's doing nothing, so interrupting for a quick config change is free. Correct?**

That assumption can cost you work. A Claude Managed Agents (beta) session with async tools can stay in the `running` status while the agent does nothing but wait. Because an agent update requires `idle`, you would have to send a `user.interrupt` event to get the change in, and that interrupt ends the work the agent is waiting for.

So the interrupt has a real price even though the agent looks inactive. If the pending work matters more than the new `tools` or `mcp_servers` values, hold the update until the session reaches `idle`.